A software reseller hands out internal badges when its account managers sign up for Claude training courses. Right now the managers post screenshots in a chat thread, and a developer copies the names into the badge tool by hand.

The Admin API can read Claude Academy enrollments directly. The developer needs an Enterprise Admin API key that holds the `read:academy` scope, where a scope is a permission chosen for the key. The enrollment data includes members' email addresses, which gives the badge tool something to match against its own user records. It also means that whoever holds the key can see those addresses.

Since `read:academy` is not a Compliance API scope, an organization owner cannot select it. The developer's request goes to the primary owner, who can select any scope.